**`not_available` through `required`: the installation scale**

`not_available` is the least permissive installation setting for an organization-owned Claude Enterprise plugin: members do not see the plugin. One step up, `available` lets it be installed on request. Next, `auto_install` installs it and allows removal. At the top, `required` installs it with no removal. The Plugins API carries these four values in fields named `installation_preference`, in `organization_installation_preference` on the plugin object, and in `default_installation_preference` on the marketplace object.